**How long does claude.ai keep me logged in if I don't touch it?**

28 days. Logging in at claude.ai creates a session with a duration of 28 days, and that duration sets how long you remain signed in to your Claude account while you're inactive on the web app. The figure is about inactivity. If you take any action on claude.ai, such as reloading the page, the session is automatically refreshed every hour to run 28 days from that point. Someone who logs in and then leaves the web app alone stays signed in for the 28-day session.